Workspace archives are the `.tar` files, one per session, that you save from `/workspace` during a database restore of self-hosted Claude Managed Agents. Their contents come from an agent, so they are untrusted. List each archive first and confirm that the expected files appear:

```bash
tar -tf "$SANDBOX.tar"
```

Here `$SANDBOX.tar` is the name that the Kubernetes copy step gives the file. Unpack an archive only in an empty directory. Do not run `git` in that directory, whether you type it yourself or an editor or shell prompt runs it for you.